**Q: Three days ago I converted my Claude Ultra subscription into a Team plan, with me as Primary Owner. Why can't I claim the team's API credits yet?**

The Team plan has to be active for 7 days first, so you have four more to wait. Upgrading from Claude Max or Ultra to Team ends the link between your Claude Console organization and the old plan, and the team's monthly Claude API credits need a claim of their own.

After day 7, a Team owner (Primary Owner or Owner) can go to **Organization settings > Billing** on claude.ai and select a Console organization in the **API credits** section. That person also needs the Admin or Billing role in the Console organization.